**Raw cURL to Claude on Amazon Bedrock. How do I sign it?**

cURL does the AWS SigV4 signing itself. Export your AWS CLI credentials into environment variables, then pass them along with the `--aws-sigv4` flag. This request calls Claude Opus 5.6 on the `bedrock-runtime` endpoint in `us-west-2`:

```bash
eval "$(aws configure export-credentials --format env)"

curl https://bedrock-runtime.us-west-2.amazonaws.com/model/global.anthropic.claude-opus-5-6/invoke \
  --aws-sigv4 "aws:amz:us-west-2:bedrock" \
  -u "$AWS_ACCESS_KEY_ID:$AWS_SECRET_ACCESS_KEY" \
  -H "x-amz-security-token: $AWS_SESSION_TOKEN" \
  -H "content-type: application/json" \
  -d '{
    "anthropic_version": "bedrock-2023-05-31",
    "max_tokens": 1024,
    "messages": [{"role": "user", "content": "Hello, world"}]
  }'
```

The access key and secret key go in `-u`, and the session token travels in the `x-amz-security-token` header. Claude Opus 5.6 also has a data retention requirement that your account must meet before the call.